**Q: Not every inquiry we get is a plain drawing. Sometimes it's nearly a part we already run, sometimes a STEP file, sometimes just a written description. How does the Claude for Manufacturing plugin quote those?**

The plugin's quoting chain handles each case differently. A part close to one you already make starts from that existing part's model, saved as a new document so the original is never touched. A 3D STEP file is read as supplied rather than rebuilt. Written specs with no drawing produce a budgetary estimate only, never a firm quote. If a customer describes a bracket in an email and attaches no drawing, for example, the number you get back is budgetary.